**Q: `resumption_token_invalid` from Claude's beta Messages API. Cause and fix?**

This HTTP 400 error means that the value in `resumption.token` is malformed or was not issued by Anthropic. The fix is to take the token from the paused response and send it unchanged.

The `details` object for the error is `BetaResumptionTokenInvalidErrorDetails`, which holds `error_code: "resumption_token_invalid"`. Keep it apart from two errors with similar names. `resumption_token_unusable`, also HTTP 400, says that the request could not continue from the token. `resumption_token_check_unavailable`, HTTP 529, says that the server cannot check the token for a temporary reason.